**We deploy Claude through Microsoft Foundry, with a second workload on Amazon Bedrock. Who do I ask to switch on Access Transparency for these?**

Neither platform can have it. Access Transparency, the feature that reports human access by Anthropic personnel as `anthropic_access` events in the Compliance API, is not available on Microsoft Foundry. Amazon Bedrock is outside it because a partner operates the platform, and the same applies to Claude Models on Google Cloud (Google managed). On those two partner-operated platforms, refer to the transparency controls that the platform itself provides. Watch for similar names: Claude Platform on AWS and Claude Models on Google Cloud (Anthropic managed) are separate offerings, and both of them are covered.